**Analysis, charts and archives without installing anything**

For data analysis through the Claude API, Claude can import pandas, numpy, scipy, scikit-learn and statsmodels straight away. Charts can be drawn with matplotlib or seaborn, and math work can use sympy or mpmath. The utility packages tqdm, python-dateutil, pytz and joblib are present too. At the shell, unzip, unrar and 7zip handle archives, and bc, rg (ripgrep), fd and sqlite are among the other commands on hand. All of these come pre-installed in the container of the code execution tool.